A whole room at the "Ship Your First Managed Agent" workshop may be using the same API key, so something has to keep one participant's cloud resources separate from another's. The workshop handles this by having Claude Code put `state.name(...)` in each `name=` argument and `state.owner()` in each `metadata=` argument. Its CLAUDE.md also requires that every cloud resource be created through a single function, `state.sync(...)`, and by no other means.